Reading, creating, updating or deleting Cloudflare resources such as Workers, DNS, R2, D1, KV and Zero Trust can be done from Claude, and other resource types are covered as well. A user begins by searching the Cloudflare API and docs, then acts on the resources in their own Cloudflare accounts. These abilities come from the Cloudflare connector in the Claude marketplace.